**Q: First deploy of the claude-quickstarts Vercel sandbox demo went through. How do I get Anthropic to actually call my function?**

Register the function's URL, `https://<project>.vercel.app/api/webhook`, in the Console under Manage -> Webhooks, subscribed to the event `session.status_run_started`. Do this in the same workspace as the self-hosted environment.

Registration issues a secret of the form `whsec_...`. Copy it, replace the placeholder you set for the first deploy, and deploy again:

```sh
vercel env rm ANTHROPIC_WEBHOOK_SECRET production
vercel env add ANTHROPIC_WEBHOOK_SECRET production
vercel deploy --prod
```

When `vercel env add` needs the value, supply the `whsec_...` secret from the Console.